**While logging an agent run I saw several thinking blocks within what looked like one reply from Claude. Bug?**

That isn't a bug. On the Claude API, a single assistant conversation turn might include multiple content blocks, for example when Claude uses tools, and it might include multiple thinking blocks, for example with interleaved thinking. A turn and a block are different units. Keep that in mind when you work with the `clear_thinking_20251015` strategy of context editing (beta, header `context-management-2025-06-27`), which manages `thinking` blocks from earlier assistant turns. Any one of those earlier turns may hold more than one thinking block.